**Ask how the user added your connector**

When a user says Claude never offered to sign them up, find out which path they took. Adding your server as a custom connector produces no offer, and neither does using Claude for Android or Claude for iOS. Installing a plugin, meaning a bundle of connectors and tools, that packages your connector with others skips the offer at that point, although it can appear while the plugin is being set up. What they missed is the beta **Continue with Claude** dialog box.